`client.messages.batches.cancel` in the Python SDK is the first step for changing a batch, because the Message Batches API does not allow a submitted batch to be modified. Cancel the current batch, then submit a new one with the changes.

```python
import anthropic

client = anthropic.Anthropic()

message_batch = client.messages.batches.cancel(
    "msgbatch_01HkcTjaV5uDC8jWR4ZsDV8d",
)
print(message_batch)
```

Cancellation might not take immediate effect. The batch's `processing_status` reads `canceling` at first and `ended` once cancellation is finalized.